**Skip all approvals is on for our users. How do I still get a prompt before Claude reads MCP resources?**

Set the wildcard entry to `"ask"` in that server's `toolPolicy`, inside its `managedMcpServers` entry:

```json
"toolPolicy": {
  "*": "ask"
}
```

In Claude Desktop on 3P 20.24353.0 or later, Claude can list and read a managed server's resources, such as documents. It normally asks first, but tasks in the **Skip all approvals** mode (also called bypass permissions mode) drop that prompt unless `"*"` is `"ask"`.

The setting has a side effect. The wildcard also applies to each tool without its own entry, so Claude will ask before every call to those tools as well.